**Q: I assumed every skill in the AI Fluency Framework was about getting better output faster. Is there any part that deals with ethics?**

There is, and it has its own competency. In the AI Fluency Framework, from Claude Academy's "AI Fluency: Framework Foundations" course, three competencies focus primarily on effectiveness and efficiency: Delegation, Description and Discernment. Your assumption fits those three reasonably well.

The fourth competency, Diligence, has a different focus. It addresses the ethical and safety aspects of working with AI. The Diligence lesson teaches how to make sure that your AI collaborations are responsible, transparent and accountable. If the ethics of working with Claude is your main interest, Diligence is the competency to study.